**Worked example: getting three weather lookups into one Claude API response**

A travel app built on the Claude API gives Claude a `get_weather` tool, and its users often ask about several cities. The developer wants parallel tool use, in which one assistant response holds several `tool_use` blocks instead of one lookup per turn. Claude 4 and later models already do this by default when a request benefits from multiple tools, and targeted prompting raises the likelihood on any model. The developer works through three changes.

*Step 1: reword the request.* The app's template produced "What's the weather in Paris? Also check London." A wording that encourages parallel calls is "Check the weather in Paris and London simultaneously." For three cities, the message can name the behavior outright: "Please use parallel tool calls to get the weather for Paris, London, and Tokyo at the same time."

*Step 2: add a system prompt line.* Users also type their own questions, so the developer adds this sentence, which is meant for Claude 4 and later models:

```text
For maximum efficiency, whenever you need to perform multiple independent operations, invoke all relevant tools simultaneously rather than sequentially.
```

*Step 3: use the stronger version if the default isn't sufficient.* The recommended stronger prompt sits inside tags and gives concrete cases:

```text
<use_parallel_tool_calls>
For maximum efficiency, whenever you perform multiple independent operations, invoke all relevant tools simultaneously rather than sequentially. Prioritize calling tools in parallel whenever possible. For example, when reading 3 files, run 3 tool calls in parallel to read all 3 files into context at the same time. When running multiple read-only commands like `ls` or `list_dir`, always run all of the commands in parallel. Err on the side of maximizing parallel tool calls rather than running too many tools sequentially.
</use_parallel_tool_calls>
```

All three changes make parallel calls more likely. When a response does contain several calls, the app returns one `tool_result` for each `tool_use` block, together in the next user message.